**After an update, every session dies with "Unable to connect to API (INVALID_PURPOSE)". But Test connection is green, so it can't be our certificates, can it?**

It can. A passing **Test connection** doesn't rule out this failure. The connection test is made by the app, while sessions are run by the agent, the Claude Code engine that sends inference requests.

In Claude Desktop 19.28495.1 or later on 3P (third-party inference), the agent can refuse a private root or intermediate certificate for either of two reasons: it isn't marked as a certificate authority, or its extended key usage leaves out server authentication. Sessions then fail with `Unable to connect to API (INVALID_PURPOSE)`. Inspect every private root and intermediate certificate in your chain for those two problems.